**Choosing a model on Amazon Bedrock for an agent that should reconsider its plan after each lookup. What are my options?**

The feature you want is interleaved thinking, where Claude reasons about a tool result before its next step. On Amazon Bedrock it is available through the Messages API on eleven models: Claude Opus 5.5, Opus 5, Opus 4.8, Opus 4.7, Sonnet 5.5, Sonnet 5, Haiku 5.5, Fable 5.1, Fable 5, Mythos 5.1 and Mythos 5.

Claude Haiku 4.5 has it in beta, and only with extended thinking, which is deprecated. Amazon Bedrock (bedrock-runtime) has its own, different model list, so check which of the two you are calling.